**Why an Owner may be unable to create MCP tunnel tokens**

When API key creation is turned off for an organization, its Owner cannot create the tokens for a Claude Enterprise MCP tunnel in claude.ai, so that setting has to be on before setup. It is one of five organization prerequisites for MCP tunnels. The other four are a location in a supported region, an Owner, the Enterprise plan, and feature access, which is obtained by asking the organization's Anthropic account team.